# When to leave dynamic workflows off in Claude Managed Agents

Dynamic workflows, part of the beta `multiagent_20261001` type (not accepted on Amazon Bedrock), let an agent launch background runs of many agents in phases. Every agent in such a run consumes tokens, which makes it worth knowing the cases that do not need them.

The clearest case is an agent whose job is simple or takes a single step, such as drafting a reply from a template. It needs no roster of agents to delegate to and no workflows. An agent that answers questions one at a time belongs in the same group, provided that answering involves no fan-out.

A second case sits in between. A tutoring agent might handle one question at a time yet hand the reading of several chapters to copies of itself. It gets a roster and has workflows turned off:

```python
multiagent={
    "type": "multiagent_20261001",
    "subagents": {"type": "enabled", "predefined_agents": roster},
    "workflows": {"type": "disabled"},
}
```

In this Python fragment, `roster` is the list of roster entries. The last member cannot be dropped. On create, an omitted `workflows` member defaults to enabled, as `subagents` does, and only `advisor` defaults to disabled.

This exception does not extend to teams. If a user asks for helpers or specialists, the agent has workflows enabled, unless that user has ruled workflows out or asked to keep costs down. With workflows on, give the session a budget, and note that the amount is counted in cents, so "500" means $5.